**Status of the `preferredDisplayMode` field**

`preferredDisplayMode` is an extension to `_meta.ui`, the metadata on an MCP App's `ui://` resource. Set to `fullscreen`, it asks Claude to open the app's view (its rendered UI) in the side panel without a click. The field isn't part of the MCP Apps specification or the MCP Apps SDK's types, so developers shouldn't expect other hosts to read it. The place where it is declared can also change.